Cache entries created by prompt caching in Claude's Message Batches API expire once their 5-minute lifetime runs out. The recommended countermeasure is to maintain a steady stream of requests, which prevents the entries from expiring and raises the likelihood of cache hits. Steady traffic improves the odds without guaranteeing anything, because cache hits for batch requests remain best-effort.